Claude for PowerPoint draws on the existing deck when it adds a new slide. It can pull data from the slides that are already there and organize the content into a structured format. It also matches the fonts, colors, and spacing of the rest of the presentation. In a fintech assessment, for example, a new slide on AI reused growth data from existing slides and laid out the application areas in a structured way.